A user who writes "I wonder if our cache layer is behind these slow pages" is thinking out loud, not ordering an edit. The right output is an assessment: the model reports what it found and stops, with no fix applied until the user asks. The same holds for problem descriptions and questions. Claude Fable 5.1 receives this instruction through an exception built into the autonomy block, the system prompt addition that otherwise pushes it to act without seeking permission.